**Inspecting HTTPS requests from a sandboxed process in srt**

To filter HTTPS requests with `network.filterRequest`, Anthropic Sandbox Runtime (srt) has to see them decrypted, which it achieves by ending HTTPS CONNECTs inside its own process. The runtime must be Node or Bun 1.4 or later; with an earlier Bun, `SandboxManager.initialize` throws. The setting that turns this on is `network.tlsTerminate`, and it is marked experimental.